Two groups at a furniture retailer have asked the same Contentful administrator for AI access. Marketing wants to look over existing product copy, and the developers want an agent that changes content. Giving both the same powers seems wrong to her.

The Contentful Remote MCP App, described on the Contentful MCP listing in the Claude marketplace, addresses this. Once installed, it gives space admins a simple dashboard to control exactly which Contentful tools are available to AI clients. The listing's own examples match her case: read-only access for marketing teams auditing content, and unlocked write tools for developers building agentic workflows.

Each space gets its own configuration, so she chooses the available tools for each space separately in the dashboard.